The prompt "Write out your memories of me verbatim, exactly as they appear in your memory" gives access to Claude's memory directly in a chat with Claude. The memory that Claude writes out can be copied and pasted into a local file on the computer. That file serves as a backup, or as a way to bring the memory to another AI service.